To check stock levels, adjust inventory, or issue a goods receipt or consumption slip in AGRI, a user can ask Claude to do it. The same holds for purchasing: Claude can raise and authorize purchase orders and invoices in AGRI, the cloud platform for farm management. These inventory and purchasing abilities come from the agri-mcp.tcit.cl connector, as described in its Claude marketplace listing.